Moving straight on to the certificate and token check is the normal course after an Owner revokes a leaked token on an MCP tunnel in Claude Enterprise. A connect token may still have open connections, and their ending is not something to wait for. The exception is a revoke that has failed two times, which calls for responding to a compromised MCP tunnel.